Five accounting tasks each have their own slash command in one Anthropic plugin. Preparing entries uses `/journal-entry`, reconciling an account uses `/reconciliation`, and generating an income statement uses `/income-statement`. Breaking down variances is the job of `/variance-analysis`, while SOX (Sarbanes-Oxley) compliance testing runs through `/sox-testing`. Together these make up the command list of the Finance & Accounting plugin, published in the GitHub repository anthropics/knowledge-work-plugins.